Setting up Metricool, checking account performance and choosing posting times are each handled by a separate skill in Claude. Setup belongs to `metricool-get-started`, performance to `metricool-insights`, and posting times to `metricool-best-time`. Those three skills are what is included in Metricool Social Media Management, the plugin that Metricool Software S.L. made for the Claude marketplace.